When the fair market value (FMV) of inventory lots falls below their cost, the tres-cost-basis skill of the TRES Finance plugin for Claude Code calls the adjustment an impairment. It treats this as one special case of a broader operation: changing the FMV of inventory lots as of a particular moment. TRES Finance names that broader operation a reevaluation.